Organizing contacts, cleaning up data, running bulk operations and understanding segmentation strategy are the four needs that one component of the ActiveCampaign plugin for Claude is meant to meet. It manages five kinds of things: contacts, lists, tags, segments and custom fields. In the plugin's marketplace listing, this component appears as `contact-operations`.